Program notes for a choir's concert ended up swapped: the lullaby carried the paragraph about the sea shanty. The choir's Ruby tool had submitted one request per song to Claude as a Message Batch, then assigned the first answer to the first song, the second to the second, and so on.

Position can't be trusted here. In the Claude Ruby SDK, `results_streaming` delivers entries in any order, which need not match the order of submission. The reliable link is `custom_id`, the label set on each request at creation and returned on each entry.

```ruby
results = {}
client.messages.batches.results_streaming(batch.id).each do |entry|
  results[entry.custom_id] = entry.result
end

lullaby = results["song-7"]
```

If the lullaby's request was created with `custom_id: "song-7"`, this lookup finds its result wherever it appeared in the stream.